A contractor joining a retail project has been handed an AWS access key, a secret and a session token. Her laptop has no AWS profile configured, and she wants to try Claude's desktop control through the client's AWS account.

The Anthropic Computer Use Demo in anthropics/claude-quickstarts has a second Bedrock option for this case: an access key and secret passed as environment variables. The profile-based option is the suggested one, but this route mounts no AWS credentials folder:

```bash
export AWS_ACCESS_KEY_ID=%your_aws_access_key%
export AWS_SECRET_ACCESS_KEY=%your_aws_secret_access_key%
export AWS_SESSION_TOKEN=%your_aws_session_token%
docker run \
    -e API_PROVIDER=bedrock \
    -e AWS_ACCESS_KEY_ID=$AWS_ACCESS_KEY_ID \
    -e AWS_SECRET_ACCESS_KEY=$AWS_SECRET_ACCESS_KEY \
    -e AWS_SESSION_TOKEN=$AWS_SESSION_TOKEN \
    -e AWS_REGION=us-west-2 \
    -v $HOME/.anthropic:/home/computeruse/.anthropic \
    -p 5900:5900 \
    -p 8501:8501 \
    -p 6080:6080 \
    -p 8080:8080 \
    -it ghcr.io/anthropics/anthropic-quickstarts:computer-use-demo-latest
```

Her credentials must carry appropriate permissions to use Claude on Bedrock.